**Detecting reasoning dropped by a fallback from Claude Fable 5.2**

To learn whether a router or fallback cost a conversation its reasoning, look in the response instead of waiting for an error, because the request succeeds when another model can't read Claude Fable 5.2's thinking blocks. First add the beta header:

```text
anthropic-beta: thinking-binding-controls-2026-08-01
```

Every block dropped because the new model (Claude Fable 5.1, for instance) couldn't read it then appears with `reason: "model_binding_mismatch"` in the response's `input_transformations` field.